**Claude's replies run long and users wait for them. What wording in the prompt fixes that?**

Tell it plainly. Asking Claude to be concise, or to reduce its verbosity when you're getting unwanted length, shortens the response, and fewer output tokens mean lower latency on the Claude API.

When you want a specific limit, express it in sentences or paragraphs. "Explain the refund policy in 3 sentences" or "reply in one paragraph" is a more effective instruction than "use exactly 80 words" or "stay below 80 words." The reason is that large language models count tokens instead of words, which makes an exact word count or a word limit a weaker way to control length than a sentence or paragraph count.